A skill whose files you deleted by hand can reappear in Claude Code, because each sync downloads them again for as long as the skill remains enabled on claude.ai. The lasting fix is to switch it off for your claude.ai account where you turned it on, restart Claude Code in the terminal, and check `/skills`. A skill that still shows calls for a 10-minute wait and another restart. This is the removal procedure for skills synced from claude.ai.